**Decision guide: `/hookify:list` found no rules**

The hookify plugin from Anthropic's claude-plugins-official GitHub repository has a command whose frontmatter describes it as "List all configured hookify rules". Invoked as `/hookify:list`, it is allowed only three tools, Glob, Read and Skill. When the project has no hookify rules, the command directs Claude to print a heading, "No Hookify Rules Configured", followed by "You haven't created any hookify rules yet." It then offers several ways to get started, and the right one depends on what you want to do.

**You want rules drawn from your conversation.** Run `/hookify`, which analyzes the conversation and creates rules. You can also give it an explicit instruction, as in the example the empty-state message shows:

```
/hookify Warn me when I use console.log
```

**You would rather write the rule yourself.** Create a rule file by hand, with a name such as:

```
.claude/hookify.my-rule.local.md
```

**You want documentation before starting.** Run `/hookify:help`.

**You learn best from existing files.** The plugin keeps example rule files in its own directory, and the empty-state message closes by pointing there:

```
${CLAUDE_PLUGIN_ROOT}/examples/
```

These options combine easily. Someone writing a first rule by hand can read `/hookify:help`, look through the example files, and then create a file under `.claude`. Running `/hookify:list` again afterward shows the new rule in the project's listing.